**`SendMessage` to Remote Control sessions on other machines (2.1.225)**

`SendMessage`, the Claude Code tool for messaging between sessions, gained the ability to start a conversation by name with your Remote Control sessions on other machines in version 2.1.225 (August 8, 2026). Previously it could only reply after those sessions messaged first. `ListAgents` shows such sessions in the form `name [ref]`. The release added a safeguard too: a Remote Control recipient you already confirmed is never swapped for a same-named session on this machine when its own list couldn't be checked.